**How to read a context trajectory for a Claude API agent**

A context trajectory is a plot of the agent's context size against turn number. It shows what tool-result clearing (`clear_tool_uses_20250919`, which drops old tool outputs) and compaction (`compact_20260112`, which replaces prior turns with a summary) each do to the window.

1. **Record the data.** Log the token count for every turn, the turns on which each edit fired, and the calls to the memory tool, which stores notes outside the window.
2. **Spot clearing.** Look for a step-down on the turn where old results were removed. Longer sessions may show several as context rises past the trigger again.
3. **Spot compaction.** Its drop is larger each time, because the summary stands in for an entire stretch of turns rather than only their tool results.
4. **Match events to causes.** In a Claude Cookbook demo of March 20, 2026, run with the betas `context-management-2025-06-27` and `compact-2026-01-12`, the line tracked an unmanaged baseline through the first four file reads. Neither edit fired until four more reads took context beyond about 330K tokens. Clearing then discarded the earliest reads, and compaction reduced the remainder to roughly 2,839 tokens. Memory was in use from the start: the agent checked `/memories` on its first turn and later saved comparative notes for future sessions.
5. **Judge the height of the line, not just its distance from the limit.** Context rot (less accurate recall as tokens accumulate) and prefill latency grow with what is in the window. A high plateau is worth lowering even on the 1M-token Sonnet 4.6 or Opus 4.6.

The plot reveals what a setting changes. Which tool fits depends on what the agent needs to do.